**Two sources of single-session plugins that add together**

A Claude Code session can draw uninstalled plugins from a command-line flag and from the environment at the same time, and the two sets combine rather than override each other. Plugins passed with `--plugin-dir` load for that session, and so do the plugins whose absolute paths appear in the environment, since Claude Code gives those paths the same treatment as flag paths. The variable to use is `CLAUDE_CODE_PLUGIN_DIRS`, which requires v2.1.280 or later. Neither route works where managed settings have turned it off.